**Code walkthrough: the Mute Bot for the Zoom Windows Meeting SDK**

The Mute Bot is a complete example in the Windows Meeting SDK architecture guide of the Zoom plugin in anthropics/knowledge-work-plugins. It mutes itself on joining and automatically accepts the host's requests to unmute.

The file opens with four includes and the SDK namespace:

```cpp
#include <windows.h>
#include <cstdint>
#include <meeting_service_components/meeting_audio_interface.h>
#include <iostream>

using namespace ZOOM_SDK_NAMESPACE;
```

Its listener class, `MuteBotAudioListener`, inherits the audio event interface `IMeetingAudioCtrlEvent` and overrides four callbacks. `onUserAudioStatusChange` and `onMuteOnEntryStatusChange` only log, and `onUserActiveAudioChange` is left empty. The fourth does the accepting, provided the handler is not null:

```cpp
void onHostRequestStartAudio(IRequestStartAudioHandler* handler) override {
    std::cout << "[AUDIO] Host requested unmute - auto accepting" << std::endl;
    if (handler) {
        handler->Accept();  // Automatically accept host request
    }
}
```

The setup function puts the listener to work (its final log line is omitted here):

```cpp
void SetupMuteBot() {
    IMeetingAudioController* audioCtrl = meetingService->GetMeetingAudioController();
    if (!audioCtrl) return;
    audioCtrl->SetEvent(new MuteBotAudioListener(audioCtrl));
    audioCtrl->JoinVoip();
    audioCtrl->MuteAudio(0, true);
}
```

The early `return` applies a general rule from the guide: a controller fetched from `meetingService` might not be available, so it is checked for `nullptr` before use. With a valid pointer, the function registers the listener through `SetEvent`, connects to meeting audio with `JoinVoip()`, and mutes the bot with `MuteAudio(0, true)`. That last call is an action, the guide's term for a controller method that changes state, as opposed to a query such as `audioCtrl->IsAudioMuted(userId)`, which only returns information.